A `thinking_turns` value of 1 on `clear_thinking_20251015` removes the thinking from all earlier assistant turns when the request's final message starts a new turn. On the Claude API, a user message starts a new turn unless it consists only of `tool_result` blocks. The count includes the turn in progress, so the new turn occupies the single slot. The strategy belongs to context editing, a beta using the `context-management-2025-06-27` header.

```python
{"type": "clear_thinking_20251015", "keep": {"type": "thinking_turns", "value": 1}}
```